# Timeline: From Sample Size to Sections 8-11 in the Clinical Trial Protocol Skill

Step 4 of the clinical-trial-protocol skill (Anthropic's `anthropics/life-sciences` repository) writes the operational, assessment and statistical sections of a protocol. Its instructions to Claude run in this order when the calculator is used and succeeds.

1. **Notice.** Before running the sample size calculator, Claude shows the user a message that the power calculation is starting and asks them to wait.
2. **Report.** Once the run succeeds, Claude gives the per-arm size (`n_per_arm`), the unadjusted total (`n_total`) and the dropout-adjusted total (`adjusted_n_total`), which serves as the final enrollment target. These results are destined for Section 9.2, Sample Size Determination.
3. **Template lookup.** Claude opens `waypoints/intervention_metadata.json`. The `protocol_template` field holds the path to the template, which may be `assets/[name].md` or a path the user provided. The `template_source` field reads `"directory"` or `"user_provided"` and exists only for logging and debugging.
4. **Reading.** Claude reads the template with attention to Sections 8-11. It also reads `waypoints/02_protocol_foundation.md` and `waypoints/03_protocol_intervention.md` to understand the existing context, especially the study design, endpoints, population and Schedule of Activities.
5. **Writing.** Claude generates Sections 8-11 according to the template's structure and regulatory requirements, adapted to the particular intervention and indication. The data come from the sample size results, the intervention metadata, the Phase 1 clinical research summary and the existing protocol draft. Two quality principles apply: comprehensive over brief, and specific over generic.